At a podcast-hosting company, the Claude API serves two kinds of work under one organization. Paying podcasters generate show notes through the dashboard, and the company's staff run their own summarization jobs. A developer tracks who asked for what in an internal database column, but that column never reaches Anthropic.

User profiles give Anthropic the separation that the column gives the company. They let Anthropic tell each end customer's traffic apart from the organization's own usage and from other end customers' traffic. Here the end customers are the podcasters, who use Claude through the company's product. With one user profile per podcaster, and that profile's ID sent on every request made for them, a restriction or a ban can apply to a single user profile instead of the company's whole organization.